**Decision guide: does Netlify Skills fit your project?**

Netlify Skills is a Claude Code plugin made up of skills, which are references on Netlify features. Four questions help to show whether it matches your work.

**Which Netlify features do you use?** Compare your project with the plugin's coverage: AI Gateway, Blobs object storage, caching, CLI and deployment, configuration, edge functions, forms, framework adapters, Image CDN, managed Postgres (Netlify DB) and serverless functions.

**Which framework is the site built with?** The plugin emphasizes framework-aware adapters for Astro, Next.js, TanStack and Vite.

**Do you want code that follows current Netlify conventions?** Alongside those adapters, the plugin emphasizes v2 functions and the use of `Netlify.env.get()` for environment variables.

**Is your work about operating a site as well as writing features?** The example prompts in the plugin's marketplace listing include tasks of that kind. One asks for caching headers and CDN purging on API routes. Another reads "Deploy my site with the Netlify CLI and set up environment variables". A third asks Claude to route AI requests through the Netlify AI Gateway.

If the answers point toward the plugin, using it starts with installation. Once Netlify Skills is installed, its skills activate automatically whenever you are working on a Netlify project. You ask Claude for help with any Netlify feature, and Claude draws on the skill relevant to that request.